Back from two weeks of vacation, a freelance marketer named Ines can't remember how many recurring jobs she gave Claude. She used to track them in a sticky note, which is now out of date. She wants to know what ran while she was away and what is due next.

Claude keeps that record for scheduled tasks, its feature on paid plans for work that runs on a schedule or on demand. Ines selects **Scheduled** in the left sidebar or under **Explore**, or opens claude.ai/scheduled-task. The page lists all the scheduled tasks she has created and lets her review both upcoming runs and past ones. Each scheduled task runs as its own session, so she can read the results of her competitor research and client summaries as she would with any other task.